**The claim-path resource that takes only `get`**

One rule in the namespaced Role for Anthropic's `cma-dispatcher`, which assigns Kubernetes sandbox pods to CMA sessions, carries just the `get` verb, with no list, watch or write verbs beside it. The rule belongs to the claim path, selected with `-claim-mode sandbox_claim`, in which session pods come from a warm pool's template. The resource that it covers is `sandboxwarmpools` in the API group `extensions.agents.x-k8s.io`.